Anthropic's article "How to scale agentic coding across your engineering organization" says effective rollouts balance speed with learning. It recommends building expertise incrementally while maintaining momentum, rather than deploying to everyone at once or creating lengthy pilot phases. The approach has three steps: start with super users in a pilot group, launch with a hackathon, and scale through internal expertise.